# Troubleshooting: a workspace spend limit has disappeared

**Symptom.** A workspace had a spend limit, it is gone, and you want to find the deletion in the Compliance API activity feed at `GET /v1/compliance/activities`.

**Check 1: look under the right type.** A deleted workspace-level API spend limit is recorded as `workspace_spend_limit_deleted`. If the missing limit applied to Claude Code, either for one member or as the workspace default, the deletion is recorded as `workspace_member_spend_limit_deleted`. Filtering `activity_types[]` on only one of the two hides the other.

**Check 2: identify the limit.** The two deletions offer different optional identifiers.

- `workspace_spend_limit_deleted`: `spend_limit_id`, `tagged_spend_limit_id`, `workspace_id`, plus `request_source`.
- `workspace_member_spend_limit_deleted`: `spend_limit_id`, `account_id`, `workspace_id`.

**Check 3: read `request_source`.** On `workspace_spend_limit_deleted`, this field takes the value `"admin_api"`, `"console"` or `"unspecified"`. It is optional and nullable, so an entry may lack it. The Claude Code deletion activity has no such field. Both types include an `actor`.

**Check 4: find the original settings.** The API limit's deletion entry lists no amount. Look for `workspace_spend_limit_created`, which records that a workspace-level API spend limit was created and may include `limit_action`, `limit_usd`, `tagged_spend_limit_id`, `workspace_id` and a `request_source` with the same three values. Of the two limit identifiers on the deletion, `tagged_spend_limit_id` is the one that the creation activity also has; creation has no `spend_limit_id`.

**Check 5: finish paging.** A page can hold fewer than `limit` activities while `has_more` is `true`. A short page does not prove that the deletion is absent, so continue until `has_more` is `false`.